**Q: I'm reviewing our response-parsing code ahead of a Claude Haiku 5.5 rollout. What does thinking change there?**

Two things. First, position no longer identifies the answer. Adaptive thinking is on by default on Claude Haiku 5.5, so a response can open with one or more `thinking` blocks, even for a request that never mentions thinking. Code that assumes the first content block holds the answer should select blocks by their `type` field instead. Skipping exactly one block isn't enough, since there may be several.

Second, the thinking text itself is omitted by default. If any part of your code reads it, set `thinking.display` to `"summarized"` in the request, and Claude Haiku 5.5 returns summarized thinking. Both behaviors differ from Claude Haiku 4.5.